**`error.type` values for message thread errors**

`error.type` takes two values across the error codes of message threads, a beta Claude Messages API feature. It is `not_found_error` for `thread_not_found`, the only 404, which says that the API can't continue the thread. Recover by sending the full conversation in a new create request:

```json
"thread": {"type": "create"}
```

It is `invalid_request_error` for the remaining four codes, all with status 400: `thread_fingerprint_mismatch`, `thread_already_continued`, `thread_continue_in_flight`, and `thread_unsupported_request`.